**Where Claude Code's request header check runs**

Claude Code's request header check looks for characters that HTTP headers can't carry, such as a line break or a curly quote, in values it is about to send as headers. The check applies in two setups: requests that go straight to the Claude API, and requests that pass through an LLM gateway. With a third-party cloud provider such as Amazon Bedrock, Claude Code sends requests without running this check first.